# Briefing: Zoom's Three MCP Endpoints and Connection Problems

**Subject.** The partner-built Zoom plugin for Claude, in anthropics/knowledge-work-plugins, bundles Zoom MCP connectors. Its troubleshooting guide lists a separate endpoint for each of three MCP surfaces.

**Endpoints.**
- Zoom MCP: `https://mcp-us.zoom.us/mcp/zoom/streamable`
- Zoom Docs MCP: `https://mcp.zoom.us/mcp/docs/streamable`
- Whiteboard MCP: `https://mcp-us.zoom.us/mcp/whiteboard/streamable`

The Docs endpoint is on the host `mcp.zoom.us`, and the other two are on `mcp-us.zoom.us`.

**When a tool is not found.** The error `Can not found tool: ... in this MCP Server` (`-32602`) has two causes: the requested tool does not exist on the active MCP server, or the request was sent to the wrong MCP surface. Re-run `tools/list` and use the current tool names that the server exposes. A request specific to Zoom Docs belongs on the dedicated Docs MCP server, and a request specific to Whiteboard should be routed to the plugin's whiteboard skill.

**When a file tool fails on scope.** This is a permissions problem on the access token, which the guide treats separately from routing. `create_file_with_content` needs the scope `docs:write:import`, and `get_file_content` needs `docs:read:export`.

**When the server is absent from the client.** If the Zoom MCP server does not show up, verify that the plugin is enabled and that the environment variable `ZOOM_MCP_ACCESS_TOKEN` is set. Then restart Claude Code, which restarts the bundled MCP server.